**`order` and `limit` on the session list endpoint**

`order` and `limit` are query parameters of `GET /v1/sessions`, which lists Claude Managed Agents (beta) sessions. `order` sorts by creation time and defaults to `desc`, placing the newest sessions first; `order=asc` puts the oldest first. `limit` sets how many sessions one page holds.

```
GET /v1/sessions?order=asc&limit=1
```

A `page` cursor, the token that fetches an adjacent page, encodes the `order` that produced it. Reusing it with a different `order` returns a 400 error.